The file `shared/secret-config.md` in Anthropic's Claude for Manufacturing plugin governs the small set of commercially sensitive values that the `onboarding` skill captures. Its first rule concerns storage. Those values belong on "the encrypted/secret side of config, not a plain-text config file that could be committed to a repo or copied between customers." The rule covers only the sensitive values, and the rest of the config can live in the clear.